**Q: Why am I supposed to ask the authorization server and MCP server owners about ports before enabling workload authorization grants? It feels like overkill.**

The check matters because of who can steer your server. On self-hosted Claude Managed Agents, anyone who can save an agent or start a session can make the server send MCP requests to any path on allowed hosts and ports. The `urls` setting for grants (a beta feature) does not limit those requests.

Never allow a port where a service trusts requests from your network. Before you allow any hosts, both owners must confirm that no port needed for grants has such a service. If either one can't confirm it, stop: the standard setup steps don't cover your case. The documentation in your release's archive describes other ways to protect that service.